Schema mismatches are rare but possible when a Claude Messages API request relies on structured outputs or strict tool use. On models later than Claude 5.5, the API can flag such a response through `stop_reason`, the field that says why generation ended. An invoice-extraction job with a fixed schema, for example, would look there before saving anything. The value to watch for is `schema_enforcement_failed`, and the right reaction is to drop the response without executing any tool call in it.